The Connectors tab of the role editor for a Claude Enterprise custom role is where connector permissions are set. It offers three levels: Always allow, Always ask, and Blocked. A level can be applied to all connectors, to a single connector, or to a single tool on a connector. A connector can also be set to Custom, which lets you set each of its tools individually.